**Q: My niece says more hashtags means more reach, so I'm assuming the canva-creator skill piles on about 30 per post. Is that what it does?**

No. The canva-creator skill in Anthropic's small-business plugin calls for 3-5 hashtags and explicitly says "not 30." Its structure for a social caption is a hook, then one product benefit, then a CTA (call to action), then those hashtags.

Voice comes from the tone markers in your content brief: if the brief says "casual and friendly," Claude is told not to write corporate copy. The skill also bans filler such as "Exciting news!" or "We're thrilled to announce" and instructs Claude to open with the value instead.